**Two AWS names, two different tool lists for Claude Managed Agents**

Claude Platform on AWS and Amazon Bedrock are separate platforms, and their support for Claude Managed Agents differs in one practical way. The difference lies in the agent toolset, the built-in tools that Claude can use autonomously within a session.

| | Claude API | Claude Platform on AWS | Amazon Bedrock |
| --- | --- | --- | --- |
| API | Managed Agents | Managed Agents | Managed Agents |
| Status | Beta | Beta | Beta |
| Models | All models | All models | All models |
| Web tool limitation | None noted | None noted | Web fetch and web search not available |

The first two columns match row for row. Claude Platform on AWS shares its listing with the Claude API: on both, a developer reaches the toolset through the Managed Agents API, in beta, with all models.

The third column matches on API, status and models, then departs on tools. Amazon Bedrock lacks `web_fetch`, which retrieves content from a URL, and `web_search`, which searches the web for information. That limitation is attached to Bedrock alone. Having "AWS" in its name does not bring Claude Platform on AWS under it.

Bedrock users have another route to one of the two capabilities. An agent there can search the web with AWS's Web Search Tool, reached through Amazon Bedrock AgentCore Gateway. This alternative is named for web search only, so it should not be counted as a replacement for `web_fetch`.

When a colleague says that an agent "runs on AWS", ask which of the two platforms is meant before planning around the built-in web tools.